Why did some teams take up an AI tool while others quietly resisted it, and which practical barriers got in the way? Those adoption questions belong in the review that follows an AI pilot. So do technical ones about how reliable the system was, where integration snagged, what surprises the data quality held, and which infrastructure needs showed up only in real-world conditions. Anthropic's Enterprise AI Transformation Guide assigns both lines of inquiry to the pilot post-mortem.